**The second SEP for Stable under SEP-3392**

SEP-3392 (Extension Lifecycle, created 2026-09-25) requires a second SEP before a Model Context Protocol (MCP) extension becomes Stable, in addition to the one that made it Beta. Stable promises that behavior is fixed within a protocol revision, so the Core Maintainers first review the evidence from Beta: real usage, independent implementations and conformance. Beta is required before Stable so that real usage accumulates while the extension is still cheap to change. The Core Maintainers can waive the Beta requirement.